Client-side fallback state is an object that the developer passes along with requests so that the middleware has a record of which model answered. The middleware is a beta Claude Platform SDK feature that retries refusals on listed fallback models. One conversation needs one state object, and that same object has to accompany each of its requests. If it is left out, no record exists, and each new turn is sent to the first model once more.